An accountant-turned-developer, Sofia, lists the templates folder of a skill on a Model Context Protocol (MCP) server, looking for the EU invoice. She sees `invoice.md`, `purchase-order.md` and an entry called `regional`, and assumes the EU file is missing.

The file is one level down. In SEP-2640, the MCP Skills Extension (Final, created 2026-04-23), `resources/directory/read` returns every direct child of a directory and is not recursive. Files carry their ordinary resource metadata, subdirectories carry `mimeType: "inode/directory"`, and an empty directory yields an empty `resources` array. To descend, the client calls the method again on the child directory:

```json
{
  "jsonrpc": "2.0",
  "id": 8,
  "method": "resources/directory/read",
  "params": {
    "uri": "skill://pdf-processing/templates/regional"
  }
}
```

That second call is where Sofia finds `eu-invoice.md`. The method is available only on servers that declare `directoryRead: true`.